Sharon Yeshaya, Chief Financial Officer of Morgan Stanley, commented on the firm's AI work in Anthropic's December 18, 2026 article: "We're no longer talking about what AI might do. We're seeing it work in production, tackling some of the most time-consuming work in Finance." She said that together with Anthropic the firm was putting the expertise of its controllers (finance staff) to work in an entirely new way, solving problems faster, strengthening its controls, and giving its people more time to focus on judgment and insights.